**Dream failed with a memory store limit error in Claude Managed Agents. Do I shrink my input store?**

That depends on which error you got, because two similar-sounding ones have different causes. Look at `error.type` on the dream, the asynchronous job (in research preview) that reorganizes a memory store using session transcripts.

- `input_memory_store_too_large`: the store you passed in is bigger than the size limit of the dreaming pipeline. Here the size of your input is the problem.
- `memory_store_org_limit_exceeded`: your organization reached its cap on memory stores at the moment the pipeline was provisioning working storage. This one is about the organization's cap, and it says nothing about how big your input store is.